**Design notes: architecture, evaluation and outcome in Jumpcut's ScriptSense**

ScriptSense is a product from the entertainment company Jumpcut that generates script coverage, which is a report on a screenplay for the entertainment teams deciding what to pursue. Anthropic's case study names Claude 3 Opus as the model Jumpcut uses. Three parts of the account fit together.

*Architecture.* Jumpcut's team gave ScriptSense a multi-step, agentic architecture. Its job is to split a script into its core components and to understand the devices of plot, character and theme from which the story is formed.

*Evaluation.* The breakdown process contains subtasks, and Jumpcut tested models on them. Dilip Rajan, Co-Founder and Head of Product of Jumpcut, described the finding: "We ran tests and evaluations across all major foundation models, which revealed that Claude performed best at the summarization and creative analysis subtasks involved in the multi-step script breakdown process. The end result was more context-rich results that help entertainment teams make informed decisions faster." The ranking is Jumpcut's own and concerns those two kinds of subtask.

*Outcome.* Following the integration of Claude, Jumpcut saw a dramatic rise in the quality of the coverage ScriptSense generated and in reported user satisfaction. Nuances in complex screenplays that had been missed before started to appear in the reports, among them implied character motivations and certain types of humor.